`environment_not_found` stands apart from the other settings and channel errors of the Claude Tag API (beta, Claude Enterprise organizations only): it has status `404`, and all the rest have `400`. Its message names the field at fault:

```text
settings.environment_id: names no environment the organization can use
```

The environment setting doesn't name any environment or runner pool that your organization can use here. Correct `settings.environment_id`, and leave the ID in the request path as it is.